Password-protecting a PDF while also setting its permissions takes one command line, and checking the file's encryption status takes another. The REFERENCE.md of the pdf skill in anthropics/skills does both with qpdf. Permissions are given as `--print=none --modify=none` inside an `--encrypt user_pass owner_pass 256` command that turns `input.pdf` into `encrypted.pdf`. The status check is `--show-encryption`.

```bash
# Add password protection with specific permissions
qpdf --encrypt user_pass owner_pass 256 --print=none --modify=none -- input.pdf encrypted.pdf
# Check encryption status
qpdf --show-encryption encrypted.pdf
```